**What the Redocly plugin for Claude includes**

The Redocly plugin in the Claude marketplace is made up of one connector and seven skills. The connector is named Redocly and connects to redocly.com. Each skill is described by the tasks it is used for, and the seven are:

- `recheck-config`
- `recheck-lint`
- `redocly`
- `redocly-api-docs`
- `redocly-authoring`
- `redocly-cli`
- `redocly-lint-rules`